**Six tools for digging through election spreadsheets**

Reporters on a data-journalism desk want an agent that finds CSV files by name, searches inside them, fixes typos and runs cleanup scripts. Their developer self-hosts the worker for Claude Managed Agents (beta) in Go and needs to know what comes built in before budgeting any time for custom tools.

The standard agent toolset has six tool implementations: `bash`, plus the file tools `read`, `write`, `edit`, `glob` and `grep`. One function returns them, and its argument is an `AgentToolContext`, the execution context that defines the working directory and path policy:

- Go: `agenttoolset.BetaAgentToolset20260401(env)`
- Python: `beta_agent_toolset_20260401(env)`
- TypeScript: `betaAgentToolset20260401(ctx)`

The desk calls it when building the tool list for the session tool runner. With `EnvironmentWorker`, the standard toolset is already the default. The context's path policy confines the five file tools but not `bash`.